**Claude for Excel: asking for reasoning and undoing changes**

Claude for Excel, Claude's spreadsheet sidebar on all paid plans, can be asked to explain its reasoning before it makes changes, and a user can always request that it walk through its thinking. If a result doesn't look right, undo (Cmd+Z or Ctrl+Z) is available. Undo reverses most actions, which means it is not guaranteed to reverse every one.